Consider two federation rules in Claude Platform's Workload Identity Federation. The first is bound to one workspace, so a token exchange may say nothing about workspaces and the server picks the only one enabled. The second is enabled for three workspaces, so the request must state which one the minted token is scoped to; the same applies to a rule enabled for all workspaces. That choice is a `wrkspc_...` tagged ID, sent as `workspace_id` to `POST /v1/oauth/token` or set for the Anthropic SDK as `ANTHROPIC_WORKSPACE_ID`.